A multiplayer game studio runs 100 past player tickets through its Claude classifier, and the test run dies at ticket 37 with an exception. The developer reused the production function, which raises an error whenever Claude declines a request. An evaluation calls for different handling: score the declined ticket as a miss and carry on.

The Claude API signals a declined request with `stop_reason` set to `"refusal"`. In the Python evaluation function, where `message` is the API response:

```python
usage = message.usage
if message.stop_reason == "refusal":
    return "", "", False, usage
```

These four values line up with the normal return, `summary, intent, correct, usage`. Summary and intent are empty, `correct` is `False`, and the token usage is still reported. One refusal therefore lowers the measured accuracy as a wrong classification, and the remaining test cases still run.